**Is there any cloud where Claude's threshold compaction is out of beta? I'd pick that one for our deployment.**

No platform offers it outside beta. Threshold compaction, which summarizes older context automatically once a conversation reaches a token threshold, has beta status everywhere it is available:

- Claude API
- Claude Platform on AWS
- Amazon Bedrock
- Amazon Bedrock (bedrock-runtime)
- Claude Models on Google Cloud (Anthropic managed)
- Claude Models on Google Cloud (Google managed)
- Microsoft Foundry

Release status therefore won't separate these options for you. The feature's beta header is `compact-2026-01-12`, and a Messages API request opts in by adding a `compact_20260112` edit to `context_management.edits`.